# Briefing: Local Development for Zoom Team Chat and Chatbot Integrations

**Subject.** This briefing covers what the Zoom plugin's deployment guide for Team Chat and Chatbot integrations asks of a developer working on a local machine. The plugin is partner-built, helps Claude plan, build and debug Zoom integrations, and lives in Anthropic's knowledge-work-plugins GitHub repository. The guide is part of its team-chat skill.

**Receiving webhooks locally.** Webhooks are requests that Zoom sends to an integration's endpoint. To test them during development, the guide says to use a tunneling tool, a program that gives the local development host an outside address and relays traffic to it. The host should be exposed over HTTPS.

**Protecting the live integration.** The guide's second piece of local testing advice is to keep both a "dev" app and a "prod" app. Its stated reason is to avoid breaking production while iterating, so work in progress belongs on the dev app.

**Handling credentials.** Among its basic requirements, the guide tells developers to keep secrets out of the repository, and it lists four by name:

| Secret | Label in the guide |
|---|---|
| `ZOOM_CLIENT_ID` | none |
| `ZOOM_CLIENT_SECRET` | none |
| `ZOOM_BOT_JID` | chatbot |
| `ZOOM_SECRET_TOKEN` | chatbot verification |

The client ID appears on that list next to the client secret, so the guide counts both as values that should not be committed. A chatbot project has the two chatbot values to keep out as well.